**Q: Our project documents are scattered over team sites and shared folders. Do I have to download and upload each one for Claude to compare them?**

No uploading is needed if you connect a work or school account through Claude's Microsoft 365 connector. Claude can search any SharePoint sites and shared drives that you have permission to access, which covers team sites, communication sites, document libraries, and shared OneDrive folders. It can also access files stored in your OneDrive and analyze their content directly. That suits your situation: you can ask Claude to locate project specifications or strategic plans, consolidate information from the different file locations, and analyze trends across multiple documents.